**One handler exception kills my whole agent**

Whenever a Python handler raises, my process exits mid-task. Claude API, `computer_toolset_20260801`. Where should I catch it?

Catch it around each individual handler call, convert it to an error result, and set a flag so that later actions in that turn are skipped:

```python
NOT_EXECUTED = "Not executed: an earlier computer action in this turn failed."
tool_results = []
failed = False
for block in response.content:
    if block.type != "tool_use" or block.toolset_name != "computer":
        continue
    result = {"type": "tool_result", "tool_use_id": block.id, "toolset_name": "computer"}
    if failed:
        result["content"] = NOT_EXECUTED
        result["is_error"] = True
    else:
        try:
            result["content"] = handle_computer_action(block.name, block.input)
        except Exception as err:
            result["content"] = f"Error: {err}"
            result["is_error"] = True
            failed = True
    tool_results.append(result)
```

`handle_computer_action` is your function that performs an action. The skip matters because Claude planned later actions expecting the earlier ones to succeed.